**Five identical attempts, five refusals, nothing billed**

Say a background job sends the same customer-billed request five times and the Claude API turns each one away before Claude begins replying. Under linked billing (Claude Platform OAuth, beta), neither you nor the customer pays for those attempts. The repeats achieve nothing either, unless the customer's connection to your user profile is only seconds old. Fix the underlying cause first: that's the rule whenever the refusal's status is `402` or `403`.